**What order does memory version history come back in, and can I narrow it to one session?**

Newest entries come first, and the results are paginated. When you list memory versions (the `memver_...` snapshots recorded for each change) in a Claude Managed Agents memory store, which is in public beta, these filters are available:

- `memory_id`
- `operation`
- `session_id`
- `api_key_id`
- `created_at_gte` and `created_at_lte`

For a single session, use `session_id`. With the Python SDK that looks like this:

```python
for v in client.beta.memory_stores.memory_versions.list(store.id, session_id=session_id):
    print(f"{v.id}: {v.operation}")
```

The two `created_at` filters set the lower and upper bounds of a time window.